**Q: Terraform user here. I've reached the last step of retiring our Enterprise Frontier Safeguards S3 bucket. How do I drop Anthropic's access without losing the data?**

Remove only the bucket's IAM roles and their policies. For customer-owned storage in Enterprise Frontier Safeguards (EFS, in beta):

1. Go to the folder that holds the bucket's Terraform file.
2. Run the removal command given in that file's header, with the region and values you used at setup.
3. Expect warnings about `-target`.
4. Confirm that each resource in the plan is an `aws_iam_role` or an `aws_iam_role_policy`.
5. Type `yes`.

Be careful with that folder afterward, since a later apply creates the roles again.